# Code review: two Claude Code launch scripts

**`deep.sh`, for the Anthropic API**

```bash
export CLAUDE_CODE_DISABLE_ADAPTIVE_THINKING=1
export MAX_THINKING_TOKENS=0
claude --model claude-opus-5 --effort xhigh
```

*Line 1:* Remove it. Opus 4.7 and later, which covers Opus 5, always use adaptive reasoning, where thinking is optional on each step. So do Fable models, Sonnet 5 and later, and Haiku 5.5. This variable matters on Opus 4.6 and Sonnet 4.6, where it brings back the previous fixed budget controlled by `MAX_THINKING_TOKENS`.

*Lines 2 and 3:* These conflict. `MAX_THINKING_TOKENS=0` disables extended thinking, the reasoning emitted before a response. With thinking off on the Anthropic API, Claude Code sends effort `high` in place of a higher level to models it knows don't accept that combination, and Opus 5 is one. Drop line 2 if you want `xhigh`. For occasional use, `Option+T` (macOS) or `Alt+T` (Windows, Linux) toggles thinking per session, and `/config` saves a global default as `alwaysThinkingEnabled` in `~/.claude/settings.json`. Thinking can't be turned off on Opus 5.5 and later, Sonnet 5.5 and later, Haiku 5.5, or Fable models.

**`cloud.sh`, for a cloud provider**

```bash
export CLAUDE_CODE_EFFORT_LEVEL=unset
claude
```

*Line 1:* Valid. `unset` equals `auto`: Claude Code sends no effort level, so a supported model gets the API's default instead of Claude Code's, and the header and footer show no level while none is sent.

*Commit message:* It promises that `Shift+Up` and `Shift+Down` adjust effort for all cloud users. On cloud providers the effort shortcuts need v2.1.354 or later with Fable 5.1 or later, or version 5.5 or later of Opus, Sonnet or Haiku, and setting `CLAUDE_CODE_DISABLE_EXPERIMENTAL_BETAS` makes them unavailable. A Claude apps gateway doesn't offer them at all.